A support technician has a ticket from a Mac user of Claude Desktop on 3P: `curl` and `npm` commands in tasks ignore the company proxy, though the app window uses it. He opens the app's logs and wants to know which line would confirm his guess.

The entry to look for reads:

```
PAC fetch from … refused: macOS requires https for this address (App Transport Security)
```

The app records it when macOS refuses to download the sandboxed shell's copy of the PAC script from a plain `http://` address. The sandboxed shell is the isolated environment where the agent's task commands execute, and a PAC (proxy auto-configuration) script tells it which proxy to use for each request. Without its copy, the shell has no proxy.

Finding the line, he asks the network team to serve the script over `https://`.